**Listing a tool's permitted callers**

Four caller values can be listed on certain tool definitions in the Claude API beta Messages endpoint (POST `/v1/messages`): `"direct"` and the code execution versions `"code_execution_20250825"`, `"code_execution_20260120"` and `"code_execution_20260521"`. The version `code_execution_20250522` is not among them. They go in an optional array called `allowed_callers`, which `text_editor_20241022`, `memory_20250818`, `computer_20250124` and `computer_20241022` all accept.

```json
{"type": "text_editor_20241022", "name": "str_replace_editor", "allowed_callers": ["direct", "code_execution_20260120"]}
```